LOAD-CLAIMS.md, the payer onboarding guide in the fraud-detection skill of Anthropic's anthropics/healthcare repository, gives Claude a rule for the payer's COB/TPL file (coordination of benefits and third-party liability). Known other coverage from that file is to be ingested as additional rows in the `enrollment` table, each carrying the other payer's `program` value. The guide also says not to create a `cob` table.